Trust acceptance in Claude Code is the user's approval of the workspace trust dialog, which an interactive session shows for an untrusted folder. It is saved per directory when Claude Code starts from a project subdirectory. The home directory is an exception: when Claude Code is started directly there, acceptance is held for the current session only and is not written to disk. The prompt therefore reappears on each launch, and no setting persists it.